"When something fails, how do I tell whether the weather service went down or the caller just sent bad input?" A graduate student maintaining her lab's data server for an AI agent keeps catching errors without knowing what kind they are.

Her server is an MCP (Model Context Protocol) server on v1 of the TypeScript SDK. The Node/TypeScript guide in the mcp-builder skill, part of Anthropic's anthropics/skills repository and intended for projects already on v1, has a checklist item for this: error handling should use proper type guards, meaning checks that establish what type a caught value is. It names two examples, `axios.isAxiosError` and `z.ZodError`. The second comes from Zod, the library the guide uses for runtime input validation. The same checklist wants error messages that are "clear, actionable, and educational" and that guide agents toward correct usage.